**My session was created without errors, so I can take it that the MCP server is up and my token is valid, right?**

A successful create call doesn't prove either. Claude Managed Agents (beta) tests neither connectivity nor credentials for Model Context Protocol (MCP) servers at session creation. What it does verify is each declared server's host against the environment's networking settings: with `limited` networking, a host that isn't allowed produces a 400 error. Creation also fails if your organization has turned off the MCP connector.

A server that can't be reached, or one that refuses the credential you supplied, doesn't stop the session from starting. The session comes up and you can interact with it. The problem is reported through a `session.error` event instead.